Marta runs infrastructure for a small design agency and manages her team's Slack setup for Claude Tag with Terraform. She spots a block in the resource schema that lists the guest rules, the model, the instructions and the reply behavior, and she wonders whether she should fill it in.

She cannot. In the Anthropic Terraform provider, which is in public beta, the `anthropic_beta_claude_tag_slack_channel` resource represents a Slack channel set up for Claude Tag. Its `sources` attribute has one nested schema per setting, including `sources.instructions`, `sources.model`, `sources.reply_mode` and `sources.guest_policy`. The attributes listed in those schemas are marked Read-Only, so Marta can read them but cannot assign them in her configuration.

The values she wants to control go in `settings` instead. The resource's documentation says that to keep a setting, you add it to `settings`.